What kind of artifact a version belongs to, and what that artifact is called, are both reported in the Claude Compliance API's artifact version metadata. The kind is written as a MIME-like type such as `application/vnd.ant.code`. Either value may arrive as a string or as null. Within the `ArtifactRetrieveResponse` object, the MIME-like type is the `artifact_type` field and the artifact title is the `title` field.